Device management is a prerequisite for setting up an endpoint detection and response (EDR) sensor in the local Claude Cowork virtual machine on Claude Desktop (beta, Team and Enterprise plans). For macOS it means an MDM tool. For Windows it means a way to set registry policy, such as Group Policy or Intune. With that in place, admins follow their EDR vendor's setup guidance, because each vendor supplies its own files and instructions.